**Q: Our repo layout puts my Claude Code plugin's eval cases somewhere other than `evals/`. How do I tell Claude Code, and can I point at a different folder for one run?**

Set `experimental.evals` in `.claude-plugin/plugin.json` to the directory that holds the cases. You only need it when they aren't in the default `evals/` directory. The value is a path or an array of paths, relative to the plugin root:

```json
{
  "name": "deploy-tools",
  "experimental": {
    "evals": "./tests/evals/"
  }
}
```

For a one-off run, use `claude plugin eval --eval-dir`, which takes priority over the manifest value. Since `evals` lives in the `experimental` object, its manifest shape may still change.